While building a Claude Code mod that polls a data export every minute, Mei reloads the mod's module often. She wonders whether the polling loops from earlier loads keep running, and she has started sketching a global list of old loops to shut down by hand.

She can drop that list. A mod runs background work on timers from the Claude Code mods API: `$.clock.every` repeats a function, as `setInterval` would, and `$.clock.after` calls it once, as `setTimeout` would, with the delay in milliseconds first. Timers started either way stop after the mod's module reloads.

```javascript
on('session.start', async ($, e, next) => {
  $.clock.every(60_000, async () => {
    $.ui.status('export checked')
  })
  return next(e)
})
```

This also means Mei cannot count on a timer surviving a reload. To end one herself before that, she calls `cancel()` on the timer that either method returns.